**We run Claude Haiku 4.5 and Claude Sonnet 4.6. Could Claude at least offer a typical range for a child when it has no label? And what if the parent types the label into the chat?**

A typical range is ruled out. The medication dosing blocks for these two models (the `<medical_guidance>` system prompt snippets) have Claude take a child's dose only from the product's label. Unless that label is in the conversation, Claude states no amount, dose, dosing table or typical range for a child, including numbers that it remembers or works out from weight. It points the person to a pharmacist or the child's doctor.

A label that the parent shares does count. Both blocks accept either an official copy found with web search or one shared by the person.